**What goes in `usage.iterations` on the Claude API?**

*I see a `usage.iterations` list. What is it, and can I pull thinking counts from it?*

It reports other model calls made for your request. Three kinds appear there as entries: compaction summaries, calls to the advisor tool, and attempts made before a server-side fallback.

All three are left out of `usage.output_tokens` and also out of `usage.output_tokens_details.thinking_tokens`, the field that gives the thinking share of output. If your requests use compaction, the advisor or fallback, those two numbers alone don't describe every model call, so read the iterations too.

As for thinking counts, the entries have none of their own. You can't break an advisor call or a pre-fallback attempt into thinking and non-thinking tokens from them.